An `ant` CLI command that attaches your own Google Cloud Storage bucket to a Claude Platform workspace, or detaches it, goes out without the beta header for Enterprise Frontier Safeguards (EFS, in beta) unless you ask for it. The gap applies to workspace requests that set `inference_data_privacy`; External Storage requests carry the header automatically. You close it by passing `efs-2026-10-01` through the `--beta` flag.

```bash
--beta efs-2026-10-01
```